Good `instructions` for Claude API on-demand compaction (beta header `compact-2026-09-04`), where Claude summarizes a conversation at your request, do two jobs: they list what the summary must retain, and they tell the model not to call tools. The summarizer's input is unaffected by the field, because it reads the whole conversation, earlier thinking included, with or without a custom prompt.

```json
{
  "compaction": {
    "type": "summarize",
    "instructions": "Summarize this recipe app design conversation. Preserve every entity and field name agreed so far, and the user's latest open request. Do not call tools; respond with the summary text only."
  }
}
```